`CameraControlManager` is an example class in the Zoom plugin's Meeting SDK guide for Windows that demonstrates a remote camera control flow. It implements `IMeetingVideoCtrlEvent`, the SDK's video event interface, so it can receive video callbacks itself. Its `Initialize` method gets the controller with `meetingService->GetMeetingVideoController()` and, when the pointer is not null, registers the object by calling `SetEvent(this)`.

```cpp
void Initialize(IMeetingService* meetingService) {
    m_videoCtrl = meetingService->GetMeetingVideoController();
    if (m_videoCtrl) {
        m_videoCtrl->SetEvent(this);
    }
}
```